A developer building a bookkeeping tool for small cafés gets a request from his non-technical cofounder. She wants to talk with Claude herself to brainstorm feature names and marketing lines. He starts sketching a small internal chat page wired to the Claude API just for her.

That page is unnecessary. Anthropic directs people who want to chat with Claude to claude.ai, at https://claude.ai. He can send her that address and go back to the bookkeeping product.

His own needs point to different resources on Claude Platform. The Claude Console at https://platform.claude.com/ is where developers craft and test prompts directly in the browser, and the Quickstart at https://platform.claude.com/docs/en/get-started teaches how to make a first API call in minutes. Those serve someone integrating Claude into an application, while claude.ai serves someone who wants a conversation.